**Q: Our users get tired of switching to email for one-time codes when a site in Claude's browser asks for one. Can Claude Desktop fetch them? I can't find a switch in the Enterprise Admin Console.**

Claude Desktop v20.10192.0 (2026-12-29) added this for third-party (3P) deployments as the setting `builtinBrowserSignInCodesEnabled`. It was off by default, and it wasn't offered in the Enterprise Admin Console, which explains why you don't see it there.

With the setting at `true`, Claude could find a one-time sign-in code in connected apps, such as email, and offer it in the built-in browser. The user approved each code. Before you turn it on, take into account that the code stayed in the chat and in its logs.